An organization on Claude Platform (Claude Console) cannot retrieve Plugin versions through the Claude API, and neither can an organization with HIPAA readiness enabled. Access depends on being a Claude Enterprise organization without that setting turned on. This availability rule belongs to the Plugins API as a whole, so it also governs Get Plugin Version, the call made with `GET /v1/organizations/plugins/{plugin_id}/versions/{version}`.